`claude-opus-5-6` (Claude Opus 5.6) takes two kinds of input, text and images, and produces one kind of output, text. Its context window is 1M tokens. Its max output is 128K tokens, a limit that applies to the synchronous Messages API. Vision-heavy workflows, computer use, large-scale refactoring and complex systems engineering are among its typical uses.